A technical writer, Greta, hears that her company approved its internal plugin marketplace for Claude Code. She opens Claude Code expecting to see it and finds nothing new.

Her administrator set only `strictKnownMarketplaces`, the managed allowlist of marketplace sources. That key decides what users may add, but it doesn't register the company marketplace for them. Greta can add an allowed marketplace herself with the `/plugin marketplace add` command, giving a source that matches the allowlist entry.

The one marketplace Claude Code registers automatically is the official Anthropic marketplace, and only when the allowlist permits it. Even then some machines are missed, such as those used solely through the VS Code extension. If the administrator wants the company marketplace to appear without action from users, it also needs an entry in `extraKnownMarketplaces`.